An operations lead at a design agency wants an assistant to answer questions from the client-projects workspace but not change it, while letting it freely build in a sandbox workspace the team uses for experiments.

The Softr connector for Claude supports that split. Softr is an AI app builder, and every action Claude takes through its connector runs with the user's own permissions. On top of that, the user chooses an access level per workspace at the time of connecting: read-only, edit, or full access. The lead could connect the client-projects workspace as read-only and the sandbox with full access. In both, Claude acts with the lead's own Softr permissions.